A corporate legal team that wants one file showing every entity and the filings calculated for it gets `compliance-tracker.yaml`, stored under `~/.claude/plugins/config/claude-for-legal/corporate-legal/entities/`. Producing that file is the closing step of initialise mode (Mode 1) in the entity-compliance skill, which belongs to the corporate-legal plugin of the `anthropics/claude-for-legal` repository. The instruction to Claude at that point is to generate the tracker with all entities and their calculated filing requirements.